**Q: I've been looking at the QuickBooks profit-and-loss response, and there's a handy `grossProfitMargin` field right at the top. I assume business-pulse just uses that for margin?**

It doesn't, and it is told never to. According to the `data_sources.md` file of the business-pulse skill in Anthropic's Small Business plugin, three top-level fields in the `profit_loss_quickbooks_account` response are unreliable: `totalExpenses`, `grossProfit` and `grossProfitMargin`. They report 0 / 100% even when the report contains real rows, which the file calls a defect in the response shape. The skill instructs Claude to ignore those three fields and to read income and expenses from the report rows or from `monthlyBreakdown` instead.